A procurement analyst needs a supplier's confidentiality agreement cleared this week, but her company's lawyers have never recorded what terms they accept. What happens to her agreement? In Anthropic's commercial-legal plugin (claude-for-legal repository), the nda-review skill tells Claude not to route an NDA to signature on defaults when attorney-reviewed positions are missing. YELLOW, the result that calls for a lawyer's eyes on specific items, is the right call in that case, because it puts the NDA in front of a human who can decide.

Claude gives her two ways forward. She can set the positions by running this command together with her commercial counsel:

```
/commercial-legal:cold-start-interview --full
```

Alternatively, she can route this NDA for attorney review.